**Glossary: terms used when streaming Claude's thinking summaries**

These entries cover streamed Claude API responses, with field names as they appear in the Anthropic Python SDK.

**`display`.** A field inside the `thinking` request parameter. Giving it the value `"summarized"` asks for a summary of Claude's thinking, which an application can stream to end users to show how the answer was reached.

**`content_block_delta`.** The stream event that carries new content for the current block. Its `delta` has a `type` that tells the code how to read it.

**`thinking_delta`.** The delta type for summary content. Read it from `delta.thinking`.

**`text_delta`.** The delta type for Claude's answer. Read it from `delta.text`, and handle it apart from `thinking_delta`.

**Signature.** The part of a thinking block that streams last. An application that continues the conversation should assemble the final message with the SDK's helper, because the helper keeps the signature.

**Thinking titles.** The feature for showing status while a user waits. It addresses the pause on Claude Opus 5.6 and Claude Sonnet 5.6, which deliver the summary only once the reasoning is finished.

**Stable.** The status of streaming thinking summaries.

**Zero data retention (ZDR).** Streaming thinking summaries is eligible for ZDR, with one exception attached: restrictions apply to Covered Models.